Claude's plugin auto-connect beta, announced on November 3, 2026, connects members to admin-configured plugins when they log in to Claude. In making that connection, Claude checks whether the person is a member of the organization, and it matches members by email. It does not check SSO (single sign-on), MFA (multi-factor authentication), or the sign-in rules that the connected app has of its own.